# Questions and answers: GitLab webhook tokens in organization plugin sync

These answers cover plugin marketplaces that an organization syncs from GitLab through **Organization settings** on claude.ai, where the webhook for automatic sync is added by hand because the access token can't create it. GitLab configurations are in public beta.

**Which GitLab field takes the token from Claude?**
The **Finish webhook setup in GitLab** dialog names it. With **Secret token**, you paste the token straight into that field. With **Signing token**, you select **Generate signing token** in GitLab and overwrite the generated value with Claude's token.

**What else does the webhook need?**
**Push events** must be on, and the webhook must be saved. After that, a push to the default branch syncs the marketplace.

**What if nobody has the token anymore?**
Replace the webhook, which produces a new token.

**Does the old token keep working alongside the new one?**
No. It stops working once the webhook is replaced.

**How is the webhook replaced on the claude.ai side?**
Open the marketplace from **Marketplaces** in **Organization settings** and select **Configure webhook** beside **Sync automatically**. Choose **Remove webhook**, which closes the dialog. Select **Configure webhook** again and then **Enable webhook** to see the new token. Claude shows a webhook token once, so copy it into GitLab before closing the dialog.

**Is anything left to do in GitLab?**
Yes. Under the project's **Settings > Webhooks**, delete the old webhook and add a new one with the URL and token that the dialog displays.